**After a restart, the overnight tasks are gone from sight**

Priya, a freelance web developer, left three coding tasks running on her laptop, and an operating system update rebooted it overnight. In the morning she opened new terminal tabs and scrolled through shell history, looking for any trace of the work.

Those tasks were Claude Code background sessions, which are full conversations that keep running without a terminal attached. They run on her own machine, so shutting it down or restarting it stops them. The place to find them again is agent view, the Claude Code screen (in research preview) that lists every background session and its state. Once the laptop is back on, she runs this in her shell:

```bash
claude agents
```

The sessions that the reboot stopped appear there as rows.